A number theorist has spent months on one stubborn conjecture, and she wants many independent attacks on it with an honest record of which ones held up. The siege skill of the math-proof plugin, published in Anthropic's claude-plugins-official GitHub repository, is built for that case. It is a Claude Code skill that works on one hard mathematics problem in rounds.

In each round a judge writes a few self-contained questions, and independent workers answer them. The judge keeps a ledger of what is proved, what is refuted and what remains open. Rounds continue until the judge concludes or the rounds run out, and a file named `proof.md` then says plainly what is and is not proved. She should set aside time before starting, because a run takes hours and dozens of worker runs.